Priya is writing a postmortem and needs the order of events for Tuesday's outage: who was paged, when it was acknowledged, when it was closed. Her director separately wants a short picture of the whole week across the company.

Both come from PagerDuty log entries, according to the `pagerduty-api` skill in Anthropic's `claude-tag-plugins` repository. For the postmortem, `GET /incidents/{id}/log_entries` returns one incident's paging, acknowledge and resolve timeline, with parameters `is_overview` and `include[]`.

For the director, `GET /log_entries` returns entries account-wide:

```
GET /log_entries?is_overview=true
```

Setting `is_overview` to true keeps only the high-level entries: trigger, escalate and resolve. She adds `since` and `until` to bound the week. `team_ids[]` narrows by team, and `include[]` accepts `incidents`, `services` or `channels`. `GET /log_entries/{id}` fetches a single entry.